The scheduled tasks toggle at **Organization settings > Capabilities > Remote sessions** is a single switch on Team and Enterprise plans, and it governs two kinds of cloud scheduled task. One kind belongs to Claude Code and is in research preview. The other is in claude.ai chat and Claude Cowork, generally available on Enterprise plans with Chat and Cowork unified turned on. The toggle must be on for either kind, so an Owner can't use it to allow the generally available kind and block the preview kind.